Exhibit labels for a science museum's visitor guide live in a database, a paragraph per object, along with a gallery name. The developer wants answers that point back to the label wording without the gallery details ever appearing as a quoted passage.

An inline plain text document with Claude API citations does this. A plain text document can be supplied inline or by a Files API `file_id`; since the label is already a string, the inline form needs no upload. In a Messages API request it looks like this:

```json
{
  "type": "document",
  "source": {
    "type": "text",
    "media_type": "text/plain",
    "data": "This pendulum shows the rotation of the Earth."
  },
  "title": "Pendulum label",
  "context": "Gallery 4, east wing",
  "citations": { "enabled": true }
}
```

Only the text in `source` is citable. The optional `title` and `context` fields reach the model but are not cited from.